**Which Compliance API activity answers an MCP question?**

The `activity_types[]` filter on `GET /v1/compliance/activities` narrows the Compliance API feed to chosen activity types. These are the types to pick for common questions about MCP servers.

**"Was a server added to our organization?"** Filter on `mcp_server_created`. Each entry gives the server's tagged ID in `mcp_server_id` and its display name in `mcp_server_name`.

**"Was a server taken away?"** Use `mcp_server_deleted`, which records the removal and reports `mcp_server_id` and `mcp_server_name`.

**"Did a credential on our MCP directory listing change?"** Use `mcp_directory_server_updated`. On a credential action, its optional `credential_types` array can list `client_id`, `client_secret`, `header` or `unspecified`. It cannot tell you the old or new value, the client ID or the header name, because those aren't recorded.

**"Did an administrator set up trust for auto-connect?"** Auto-connect is enterprise managed authorization. Filter on `mcp_server_managed_auth_issuer_registered`, which logs an administrator's request that an MCP server's authorization server trust an identity issuer. Accepted, refused and unclear results are all logged. Expect gaps: most attempts that stopped before Claude tried to send the request, such as a decline at the authorization server's sign-in page, leave no record, and on rare occasions a later-stage attempt leaves none either.

**"Are users obtaining access tokens through auto-connect?"** Choose `mcp_server_managed_auth_token_exchanged`, which reports the outcomes of attempted token exchanges for an MCP server. It is not a full tally of failures. Repeated failures with one cause may be reported once until the cause changes. Requests refused before any exchange was attempted are omitted, with two exceptions: the "connector_scope_not_granted" and "identity_assertion_refused" failures are reported.